**Q: People keep saying "use the confusion matrix" for my Claude app that decides whether a product review is off-topic. I've never done this. What goes in the report?**

The confusion matrix compares the app's labels with the correct ones, and it's the natural metric family for a classification task. Treat off-topic reviews as positives and on-topic reviews as negatives, then report each of these separately:

- **Precision** (positives): of the reviews flagged off-topic, the share that really are.
- **Recall** (positives): of the truly off-topic reviews, the share that were flagged.
- **Specificity** (negatives): of the on-topic reviews, the share correctly left unflagged.
- **False-positive rate**: the share of on-topic reviews wrongly flagged.

Overall accuracy stays in the report too, alongside these four metrics. This requires a dataset with labeled positive and negative cases.